Residents using a smart-home assistant report that "turn off the porch light" sometimes produces a reply with what looks like a function call printed in it, while the light stays on. The assistant runs Claude Opus 5 on the Claude API with `"thinking": {"type": "disabled"}`.

With thinking off, Claude Opus 5 can write a tool call into its text, or include `<thinking>` and other internal tags there. A tool call that lands in text never runs, which explains the light. It also stays in the conversation history for later turns.

The fix is to stop disabling thinking and use adaptive thinking at a lower effort level:

```json
"thinking": {"type": "adaptive"},
"output_config": {"effort": "low"}
```

Leaving out `thinking` altogether also selects adaptive thinking, so the developer can delete the field and keep only the lower effort setting.